**A colleague says docstrings matter for Claude tools in Python. Aren't they just comments for humans?**

Not with `@beta_tool`. That decorator, part of the beta tool runner in Anthropic's Python SDK, inspects the function's arguments and docstring and derives the tool's JSON schema from them, which spares you from writing one by hand. A typical tool has type hints, a summary line, and an `Args:` section that describes each parameter:

```python
import json
from anthropic import Anthropic, beta_tool

@beta_tool
def get_weather(location: str, unit: str = "fahrenheit") -> str:
    """Get the current weather in a given location.

    Args:
        location: The city and state, e.g. San Francisco, CA
        unit: Temperature unit, either 'celsius' or 'fahrenheit'
    """
    return json.dumps({"temperature": "20°C", "condition": "Sunny"})
```

If you use the async client, decorate an `async def` function with `@beta_async_tool` instead.